An analyst asks for a write-up of a covered company's newest quarter and worries that an AI model will not know which quarter that is. How can she be sure the right release is used?

The earnings-analysis skill, in the earnings-reviewer agent plugin of Anthropic's GitHub repository anthropics/financial-services, addresses this in its Data Collection phase. It warns "TRAINING DATA IS OUTDATED" and tells Claude to complete four steps in order before starting:

1. Check today's date and write it down.
2. Run a web search for "[Company] latest earnings results".
3. Confirm that the earnings release is within the last 3 months.
4. Verify that the earnings call transcript date matches the release date.

Claude is also told to write down the release date it found. If the dates don't match, or are more than 3 months old, the skill tells Claude to search again.